Human supervision of ABC Legal's Claude Managed Agents happens in Slack: agents post their actions or recommendations there, and employees answer in threads and react with emoji. For code review, the legal document delivery company gets a public, searchable record of what was decided, because every review lands in a shared Slack channel with the pull request named and its resulting counts listed. The internal code review agent producing that record is called Hank.